**Q: I just saved a retention period for Claude Tag sessions and now I'm second-guessing the number. If I turn Claude Tag off, that pauses the deleting, right? How fast does it move anyway?**

Turning Claude Tag off doesn't stop it. Under the **Retention period for Claude Tag sessions** setting on the Enterprise plan, deleting can start within an hour of saving and can take up to 30 additional days.

The control for stopping is the setting itself. Go to **Organization settings > Data and privacy**, find the row in the **Data retention** section, select **Off** in its unit menu or enter a different number of days, click **Apply changes**, and then click **Confirm changes**. Act promptly, since sessions that have already been deleted can't be recovered.